**When Effort, Autocompaction and context management reached Ruby**

Effort, Autocompaction, Computer Use v5 and advanced tool use features all landed in the Anthropic Ruby SDK on 2025-11-24, in release 1.16.0, which also brought Claude Opus 4.5. Context management features were older, shipping on 2025-09-29 in release 1.10.0 beside Claude Sonnet 4.5. Earlier still, on 2025-08-05, release 1.4.0 introduced the model ID `claude-opus-4-1-20250805`.